Claude Cowork found its most engaged users among legal professionals, according to Anthropic's article "Claude for the legal industry." Anthropic wrote that it had released its first legal plugin earlier in the year of the article, and that in the months since, legal professionals had become the most engaged Claude Cowork users of any knowledge-work function. The company said it was building on that with a much larger set of tools.